**I'm new to AI coding tools and curious how much real code they produce. Has Windsurf said how much its AI writes at customer companies?**

It has. Jeff Wang of Windsurf, the AI coding platform that uses Claude, said in Anthropic's case study: "In companies that install Windsurf, nearly half of all new committed code is written by our AI." The claim has a specific scope. It applies to companies that have installed Windsurf, and it counts new committed code, meaning code newly saved into a project's repository, rather than all the code those companies own. The figure is Windsurf's own statement about its AI.